**Design note: schemas and token budgets for a product-catalog extractor on Claude Opus 5.6**

*Context.* The service is moving from Claude Opus 5.5. It turns product descriptions into records with structured outputs (JSON answers constrained by a schema) and strict tools (tools whose input is constrained by a schema).

*Decision 1: absent values are legal.* Many descriptions give no weight. When a schema demands a value that the text doesn't contain, Claude Opus 5.6 can invent one or miss the schema, and retrying might not fix it. The `weight` field must either be optional or accept `null`. Our prompt says to return `null`, so the schema has to permit it.

*Decision 2: standard keywords only.* Claude Opus 5.6 returns a 400 error for most keywords outside JSON Schema, so we strip them. The `nullable` keyword becomes an `anyOf` pairing the original schema with a null type:

```json
{ "anyOf": [{ "type": "string" }, { "type": "null" }] }
```

Rewriting a tool's schema counts as editing earlier turns, and Claude Opus 5.6 conversations need to be append-only. New schemas ship in new conversations where possible.

*Decision 3: use the higher complexity limits.* Claude 5.5 and earlier models allowed 20 strict tools per request, and Claude Opus 5.6 allows 256. The limits on optional and union-type parameters don't apply to it. The other JSON Schema limitations remain, such as `additionalProperties: false` on every object in a strict tool's schema.

*Decision 4: budget and retries.* A Claude Opus 5.6 response can consume more output tokens than it returns, so `max_tokens` is about double the expected output, thinking included. We retry 429 and 529 errors, which can occur while the API compiles a JSON output schema.